Olivia, a graduate student in economics, is looking at a historical test of trading rules she designed, and the numbers look strong. Her roommate asks whether this means the tool is telling her to invest, and whether next month will look the same.

The tool is Keel, a Claude marketplace plugin for building and backtesting strategies for Hyperliquid crypto perpetual futures (perps), and its listing answers no on both counts: "Keel measures the strategies you design. It does not give investment advice or recommendations, and backtest results do not predict future returns."

A backtest runs a strategy's rules over past data, and Keel's backtests use real Hyperliquid history with fees and slippage. What Olivia has is a measurement of how her own design would have behaved over that history. Keel has not recommended the strategy, and the result carries no forecast of future returns.